Two statements move a PDF from local disk to the Claude Files API in Rust. The first describes the file by its path and content type, and the second sends it. Order matters in the first statement: building the value from a path is asynchronous and fallible, so `.await?` comes before the content type is set. In the Anthropic Rust SDK, the pieces are `Upload::from_path`, `content_type()` and `client.files().upload(...)`.

```rust
use anthropic::Upload;

let upload = Upload::from_path("manual.pdf").await?.content_type("application/pdf");
let file = client.files().upload(upload).await?;
```